**`mcpServers`, `McpServers`, `MCPServers`: one field, three spellings**

`mcpServers` (Java, PHP), `McpServers` (C#), and `MCPServers` (Go) all name the `mcp_servers` array that declares Model Context Protocol (MCP) servers in Claude Managed Agents (beta). `mcp_server_name` follows the same split: `mcpServerName`, `McpServerName`, `MCPServerName`. The `url` field is `Url` in C# and `URL` in Go. Java and PHP write `defaultConfig`, `defaultConfig.enabled`, and `permissionPolicy`. C# and Go agree on `Tools`, `Type`, `Name`, `DefaultConfig`, `Configs`, `Enabled`, and `PermissionPolicy`.